**Retrieve Message Batch results on Google Cloud (Anthropic managed)**

Google Cloud (Anthropic managed) exposes Retrieve Message Batch results at `claude.googleapis.com`. The URL holds the project, the `global` location and the workspace, followed by `invoke` and the standard path `/v1/messages/batches/{message_batch_id}/results`:

```bash
curl https://claude.googleapis.com/v1/projects/$ANTHROPIC_GOOGLE_CLOUD_PROJECT/locations/global/workspaces/$ANTHROPIC_GOOGLE_CLOUD_WORKSPACE_ID/invoke/v1/messages/batches/$MESSAGE_BATCH_ID/results \
    -H 'anthropic-version: 2026-10-21' \
    -H "Authorization: Bearer $(gcloud auth application-default print-access-token)"
```

The response streams the Claude Message Batch's results as a `.jsonl` file, and `custom_id` matches each line to its request because order is not guaranteed.